Two colleagues at a software firm share a complaint. One runs a tutoring chatbot whose sessions stretch on for many turns, with lengthy instructions and uploaded worksheets. The other maintains an editor helper that suggests code and answers questions about the company's repository. Both tools keep resending the same material.

Anthropic recommends prompt caching, which caches frequently used context between API calls, for both kinds of product. For conversational agents, it reduces cost and latency in extended conversations, especially those with long instructions or uploaded documents, which describes the tutoring bot. For coding assistants, Anthropic suggests keeping a summarized version of the codebase in the prompt, which improves autocomplete and codebase Q&A. The second colleague would therefore write a summary of the repository, place it in the prompt and cache it across requests.